**Design note: where Claude session data lives and how long it stays**

This note compares three sources of session data for a Claude Enterprise organization: Compliance API local sessions (run on users' machines), Compliance API remote sessions (run in the cloud), and OpenTelemetry logging, which is available for Cowork and Claude Code.

**Hosting and access.** Anthropic hosts both Compliance API families. An exporter pulls from them over HTTPS with the Compliance Access Key the organization already has. OpenTelemetry pushes a stream to an OTLP collector. That route needs an admin to set the OTLP endpoint and content-capture settings, and the collector and storage are yours to run.

**Retention.** Anthropic keeps local sessions for 6 years by default. A finite custom conversation retention period replaces that default, and enabling HIPAA readiness makes it 30 days. Remote sessions are held by Anthropic too, with no default period. OpenTelemetry data is governed by your own infrastructure and policies.

**Encryption dependency.** With customer-managed encryption keys, local transcripts are encrypted under your key and served as usual. An exporter should expect 503 Service Unavailable from the messages endpoint for affected pages whenever that key is disabled, revoked, or cannot be reached. Such messages are never marked `not_captured`, and list and metadata calls continue unaffected.

**Telling records apart.** Local IDs carry the prefix `clls_`, and their `product_surface` is `cowork`, `claude_code`, `claude_science`, `claude_in_chrome`, or a value starting with `office_agents`. Remote IDs carry `cse_`, with `cowork_remote`, `claude_tag`, or `claude_projects`. Neither field applies to OpenTelemetry.

**Gaps to fill elsewhere.** Session endpoints leave out token usage and cost, along with host and device metadata such as terminal type and workspace paths. OpenTelemetry supplies both kinds, and the Claude Enterprise Analytics API is another route to usage and cost.